A team building a multi-turn math tutor sends Claude's earlier reasoning back with each request, so the model can build on how it worked a problem three turns ago. They are choosing a model and want to know where the platform's rules on reusing that reasoning apply.

The feature is preserved thinking, which determines whether a model can use a thinking block (its reasoning from an earlier turn) that your code returns. Only select models have it, nine in total: Claude Fable 5.2, Claude Mythos 5.2, Claude Fable 5.1, Claude Mythos 5.1, Claude Opus 5.6, Claude Opus 5.5, Claude Sonnet 5.6, Claude Sonnet 5.5, and Claude Haiku 5.5.

Availability also depends on the platform. The Claude API offers it on all nine, while Microsoft Foundry (hosted on Azure) offers it on four, so the team should check the model and the platform together.